# Sample incident review: an archive rule fails the EFS daily check

This illustrative review concerns an Amazon S3 bucket used as customer-owned storage for Enterprise Frontier Safeguards (EFS, in beta).

**What happened.** An engineer applied a standard cost template to every bucket in the account. It added a lifecycle rule that archives older objects under `safeguards-data/`. Anthropic checks each in-use bucket once a day, and this one moved to **Failed last check**.

**Why it failed.** A lifecycle rule that archives or expires objects makes an EFS bucket fail the daily check and also **Test setup**, the check a bucket passes to become **Ready**. Turning on S3 Object Lock has the same result. The lifecycle rules should change only by setting `ReviewExpiryDays`.

**Assumption that didn't hold.** The engineer treated `safeguards-data/` as separate from the rules for `slab/`, `slab-manifest/`, and `media/`. In a bucket that uses `safeguards-data/`, those prefixes beneath it are governed by the same deletion and version-protection rules as at the top level.

**Where the rules sit.** With versioning on and the `NobodyHardDeletesSlabVersions` statement in the bucket policy, nothing but the lifecycle rules can permanently delete an object version under `slab/`. Anthropic's roles can't change the lifecycle rules, versioning, or the bucket policy, so they couldn't have added this rule and can't take it out.

**Actions.**

- Remove the added rule and exclude the bucket from the template.
- Keep the objects Anthropic wrote unchanged, leftovers included, for as long as a workspace uses the bucket.
- If the leftovers can't be kept, raise it with the Anthropic account team. The exception is when the storage destination is being deleted.